An escape-room puzzle designer tool is moving from a stored password-like secret to signed tokens from the company's identity provider. While cleaning up, the engineer deletes the old credential lines and keeps only the signed token in the request.

He removed too much. With Claude Platform OAuth (beta, parameters may change), the signed JWT is the client assertion, and it travels with two companions in the `POST` body of every request to the pushed authorization request (PAR), token and revocation endpoints. `client_id` is still required, and `client_assertion_type` has one fixed value. A refresh call shows all three:

```bash
curl https://auth.claude.com/v1/oauth/token \
  -H "Content-Type: application/x-www-form-urlencoded" \
  --data-urlencode "grant_type=refresh_token" \
  --data-urlencode "refresh_token=$REFRESH_TOKEN" \
  --data-urlencode "client_id=$CLIENT_ID" \
  --data-urlencode "client_assertion_type=urn:ietf:params:oauth:client-assertion-type:jwt-bearer" \
  --data-urlencode "client_assertion=$ASSERTION"
```